On Google Cloud, the self-hosted Agent Proxy for Claude Code looks for the metadata server at `169.254.169.254` by default. Another address must be an IP address (host names are refused), may include a port, and needs brackets if it is IPv6. Session traffic isn't sent there by the proxy. That address is set in `GCE_METADATA_HOST`. To take the proxy's Google Cloud identity from a credential file instead of the metadata server, put the file's path in `GOOGLE_APPLICATION_CREDENTIALS`.

```bash
export GCE_METADATA_HOST=169.254.169.254
```